**Hooks and app settings under `reach: privileged`**

`reach: privileged` is what the Claude Enterprise Plugins API reports for a plugin version that is not `remote` and declares a hook or app settings. Every type of hook counts, a hook that posts to a URL included. App settings here means settings that the plugin applies to the member's app. Whatever privileged item runs or takes effect does so where the member's session runs, possibly on the member's own computer, and some items can still send data elsewhere from that location.